**An SDK in the sandbox expects its key in an env var**

A script that an agent writes in Claude Managed Agents may import a third-party SDK that picks up its API key from the environment. If that SDK copies the key unchanged into a request header or body, the key can live in a vault as an `environment_variable` credential. Command-line tools and `curl` commands run through `bash` qualify on the same terms. The approach fails when the secret sits in the URL path, because paths are never substituted, and it is not yet available on self-hosted sandboxes.